**Q: WinForms, Zoom Video SDK wrapper. How do I safely put each incoming frame in a PictureBox?**

Check `InvokeRequired` first. The UI Integration Guide for Zoom Video SDK Windows, in the partner-built Zoom plugin of Anthropic's knowledge-work-plugins repository, shows a handler for the C++/CLI wrapper's `VideoFrameReceived` event, which is fired from native callbacks on background threads. When `InvokeRequired` is true, the handler passes the assignment to the UI thread with `BeginInvoke`. When it is false, the handler sets `pictureBox.Image = e.Frame` directly.

```csharp
wrapper.VideoFrameReceived += (sender, e) => {
    if (InvokeRequired) {
        BeginInvoke(new Action(() => pictureBox.Image = e.Frame));
    } else {
        pictureBox.Image = e.Frame;
    }
};
```